**Event-level watchdog**

The event-level watchdog is one of the four timers that Claude Code uses to abort a quiet streaming model response. It fires when no response events parse, and its default timeout is 300 seconds. It runs on every provider. On connections other than Amazon Bedrock where the byte-level watchdog also runs, arriving bytes such as keep-alive pings can reset it for a limited time.